A Rails developer named Tomasz has an empty folder and a plan: a command-line assistant in Ruby that lets Claude call tools on a separate server. He doesn't know which gems to install or how to lay out the project.

What he is building is a Model Context Protocol (MCP) client, and the Ruby MCP client tutorial sets it up with a Gemfile, three gems (`anthropic`, `dotenv` and `mcp`) and one main file. With Ruby 3.2.0 or higher installed, he runs this on macOS or Linux:

```bash
mkdir mcp-client
cd mcp-client
bundle init
bundle add anthropic dotenv mcp
touch client.rb
```

`bundle init` creates the Gemfile and `bundle add` adds the dependencies. His teammate on Windows runs the same commands in PowerShell, except for the last one, which becomes `new-item client.rb`.